**The role is gone, yet the account is still listed**

On Monday, an engineer at a bike-sharing company deleted the `AnthropicVerification` role from the company's AWS account, assuming that this would end its connection to Anthropic. On Tuesday, a colleague asks whether the account has to be linked again from the beginning.

It doesn't, because the link never ended. The role was only the verification access that an admin granted when the account was linked in Anthropic's Verification Portal. Removing that access is allowed at any time, and the cloud account stays linked afterward.

One thing does change. For an AWS account or a Google Cloud project, refreshing the linked account is unavailable until the access is granted again, so the team must restore it before any refresh. If the engineer really wanted the link ended, the route is the Anthropic account team or Anthropic support.